Claude Opus 5.5 to Claude Opus 5.6 is a migration at unchanged prices. Messages API code also keeps its settings for thinking and for tool choice. Two checks come before the switch from `claude-opus-5-5` to `claude-opus-5-6`. The first is the data retention requirement of Claude Opus 5.6, which requests must meet. The second is whether the code edits earlier turns of a conversation, because earlier turns must stay unchanged when thinking blocks are sent back. Breaking either rule can return a 400 error.